An unattended Claude API job needs a key that survives one person's departure, and such a key has to act as something other than a person. On Claude Platform that identity is a service account. If none suitable exists yet, the work falls to an organization admin, who goes to `platform.claude.com/keys/service-accounts`, the Claude Console's Service accounts page, to create it and who also adds it to the workspace.